Null and missing look identical in the plain fields of an Anthropic Go SDK response, because both produce the zero value. The raw JSON separates the two cases: it is the text `"null"` when the API sent a null and the empty string `""` when the property never appeared, while a body like `{"owners": 1}` yields `"1"` for `owners`. That text is read with the `.Raw()` method on the property's metadata in the struct's `JSON` field, and `respjson.Null` and `respjson.Omitted` name the two special results.

```go
// res is a response struct with a Name property (illustrative)
switch res.JSON.Name.Raw() {
case respjson.Null:
	fmt.Println("sent as null")
case respjson.Omitted:
	fmt.Println("not sent")
}
```